**Planning brief: scoping preserved-thinking work for the quarter**

*Audience:* an engineering manager with three services moving to Claude Mythos 5.2, a model with preserved thinking. On such models the Claude API accepts a replayed `thinking` block only when the conversation before it matches the record in its `signature`.

**Which services need effort?**
Begin by asking whether each harness is already append-only for prompt caching. One that never changes anything it has sent, directly or indirectly, has no additional price to pay, since the caching rule and the preserved-thinking rule are very nearly identical. Budget time for the services that rewrite earlier turns.

**What will engineers run?**
The `/claude-api` subcommands split the job. For learning, `migrate` describes the check and lists the append-only form of each edit. For an existing harness, `preserved-thinking-migration` turns that into action as a cycle of scan, measure, fix and re-measure.

**What inputs and outputs should the plan name?**
The workflow's first step settles scope, quality bar and baseline, so owners should arrive ready to agree on those. While it runs, it reports a break profile, a ranking of causes, and a measured result per fix. Accept the work against two final deliverables: the break profile and the changes.

**Does the cost project have to finish first?**
No. `cost-optimize` is a sibling workflow and can be scheduled in either order. Avoid double-booking, though: a mid-task cache-breaker on its list is the same finding as a thinking break. Because most edits that invalidate thinking also restart the prompt cache, the cost team will usually see these fixes in its cache-hit numbers.